**Email to a product manager: what we know about our Claude API wait times before spending anything**

Hi Dana,

You asked how much faster the recipe assistant could get, and why my notes contain no numbers in seconds.

So far I have used only evidence that costs nothing in API charges. There are three ways to find where time goes in an application built on the Claude API: its existing timing logs, its source code, and a timed baseline run, which sends real requests through the current setup and times them. The baseline run is the expensive one because those requests are billed. I need your approval before running it.

Our logs are thin, so most of what I have comes from the code. I would have read it even with excellent logs, because logs do not show structure. The code that builds each request and the agent loop that repeats calls are the only places those facts appear. There I found a long prompt that is read again on every call without caching.

Since nothing has been timed, I rank each change only as largest, medium or small. A figure in seconds has to come from actual timing, and an estimate written that way would pass for a measurement.

- Prompt caching, with static content first: largest.
- Fewer model calls per task: medium.
- Fast mode, for faster output on our long answers: medium, **costs more**.

Fast mode stays on the list because it fits our workload. Leaving out a paid option would be as wrong as pushing you toward it. When I send dollar figures for the baseline run, its price will be next to it, taken from the current pricing information.

Thanks,
Ravi